`role_ids` is a List of String attribute in the `anthropic_rbac_groups` data source of the Anthropic Terraform provider. For each RBAC (role-based access control) Group in `items`, it holds the RBAC Role IDs attached to that group. The list reports attachments without changing them: role attachment is managed in the admin settings and is read-only on this API.